**Get Connector Usage (Claude API)**

Get Connector Usage is an organization analytics endpoint in the Claude API, documented under the Connectors heading. It is called with the HTTP method GET at this path:

```
GET /v1/organizations/analytics/connectors
```

The endpoint returns usage broken down by connector for a given day. Its results use cursor-based pagination, which means that they are read in pages and a cursor marks the position in the results.